**Reading what the user passed to `/compact` from a hook**

Text that a Claude Code user passes to `/compact` is visible to a hook before compaction starts. It arrives in the `custom_instructions` field of the PreCompact event's JSON input. A script reading that field has to handle `null`, which appears in two cases: a bare `/compact` with no text, and every automatic compaction. To tell those cases apart, check the companion field `trigger`, which is `manual` or `auto`. A bare `/compact` produces these two fields alongside the common ones (`session_id`, `transcript_path`, `cwd`, `hook_event_name`):

```json
{
  "trigger": "manual",
  "custom_instructions": null
}
```